**Q: Why does sample code for Claude's Message Batches API declare `let mut batch`? I figured the value updates its own status once it's created.**

Getting the current state means asking for it again. In the Anthropic Rust SDK, you call `batches.retrieve(&batch.id).await?` and assign the returned value back to `batch`. That reassignment is the reason for `mut`.

```rust
let mut batch = batches.create(requests).await?;

while batch.processing_status != MessageBatchProcessingStatus::Ended {
    tokio::time::sleep(std::time::Duration::from_secs(60)).await;
    batch = batches.retrieve(&batch.id).await?;
}
```

The loop's condition defines completion: a Message Batch is finished when `batch.processing_status` equals `MessageBatchProcessingStatus::Ended`. For any other status, wait and retrieve again. Without the `batch = ...` line, the condition would keep testing the status returned by `create`.